A slide full of bullets can be turned into a diagram or a native PowerPoint chart that stays editable, for example with a prompt such as "Turn these bullets into a process flow diagram." Context that lives outside the presentation can be brought in too, by way of connectors. The add-in that does both is Claude for PowerPoint, generally available on Pro, Max, Team, and Enterprise plans.